A contractor writing a changelog summarizer for a drone-mapping company has finished the CI workflow and wants it to call Claude without a stored secret. She is an ordinary member of the company's organization and asks whether she can finish the job alone.

What she wants is Workload Identity Federation (WIF), built for code running in CI, on a server, or in a cluster. It lets that code call the Claude API with short-lived tokens, based on a signed token from an identity provider such as GitHub Actions.

The setup falls to an organization admin, who does it in the Claude Console. Her next step is to ask the company's admin and name the identity provider, because each provider has its own setup guide. For her workflow that is "Use WIF with GitHub Actions." For work on her own computer, `ant auth login` is the method instead.